An Admin API key will not work for editing a service account in the Claude API. The credential that does work is an OAuth access token scoped to `org:admin`, and there are two ways to obtain one: run `ant auth login --scope org:admin`, or get the token through a workload identity federation rule. This requirement belongs to the Update Service Account endpoint, `POST /v1/organizations/service_accounts/{service_account_id}`, which changes an account's `description` or `organization_role`.